**Do I lose retries if I call a path the SDK's types don't cover?**

*There's an undocumented Claude API endpoint I want to try from TypeScript. I figured I'd drop down to plain `fetch` and rewrite the retry logic myself, which I'm not thrilled about.*

You can keep using the client. The Anthropic TypeScript SDK is typed for the documented API, but it also exposes HTTP verb methods, such as `client.get` and `client.post`, for undocumented endpoints. Give the method a path, then supply the body and query arguments in an object:

```typescript
await client.post("/some/path", {
  body: { some_prop: "foo" },
  query: { some_query_arg: "bar" }
});
```

Requests made this way respect the options set on the client, and that includes retries, so the retry logic doesn't need rewriting.